**Searching for a "resume" event that does not exist**

A charity's annual donor report was half written when its agent stopped for lack of funds. The volunteer developer combs through the list of things a client can send to a session on Claude Managed Agents, hoping to find one that restarts the work.

No event does that. A session idle with `stop_reason: budget_reached` continues only when the session's budget itself is updated, and the update takes one of two forms. The first sets the budget to a value above the consumed list cost, the cost tracked for the session so far. The amount is in cents, so "500" is $5. The second removes the budget:

```json
{ "budget": null }
```

Setting a new amount keeps a limit in force, while removal leaves the session without that cap. Once either update is accepted, the paused work resumes automatically.